The G2 listing on the Claude marketplace names four things that teams can do with the G2 MCP server. They can automatically prioritize accounts, personalize outreach, inform messaging and uncover market trends. The listing sums up these uses as "turning trusted, first-party buyer data into action," and the description of the data as trusted and first-party is the listing's own.